Suppose the RFQ-to-quote chain of the claude-for-manufacturing plugin turns up a cheaper way to make a part. That idea is recorded in `cost_down_proposals` for the estimator to consider, and it is not offered to the customer as a change. It stays inside the plant because everything in the document that holds it does: the model was generated by the plant for estimating, and is neither a proposal nor the customer's own design. That document is the geometry estimate, an internal aid that is never sent out.